A user profile for each end customer (a person or company using Claude through your product) addresses shared enforcement on Claude Platform. Anthropic runs automated safety classifiers over API traffic. Without profiles, every customer's requests arrive under your organization, so one customer can trigger an action that covers the organization as a whole. With profiles, a safety restriction or ban can apply to the one profile involved. In the case where it does, your other customers' requests are unaffected.